GDPR, SOX, and HIPAA are the three sets of regulatory requirements that Anthropic names when describing agents built to audit code for compliance. An agent like this understands the specific requirements, checks a codebase for compliance issues on a continuous basis, and puts the required controls and documentation in place automatically. Anthropic's guide "Scaling agentic coding across your organization," with insights as of August 2025, calls them regulatory compliance agents.